**Any gotchas with `ant beta:vaults:credentials create` before I script grant credentials for self-hosted Claude Managed Agents?**

Two, when the credential is of type `wag`, the type used for workload authorization grants (beta). The `--beta` flag replaces the default beta instead of adding to it, so name both betas. Also, some `ant` releases drop `scope` from standard input without reporting an error, so pass `auth` through `--auth`:

```bash
ant beta:vaults:credentials create \
  --vault-id vlt_011CZkZDLs7fYzm3hXhGLUvx \
  --display-name Tickets \
  --beta managed-agents-2026-04-01,self-hosted-2026-12-01 \
  --auth '{type: wag, mcp_server_url: "https://mcp.example.com/tickets", scope: "tickets:read"}'
```

Among the steps for giving an agent access, creating this credential is the only request that needs `self-hosted-2026-12-01`.